`/ultrareview`, the review command in Claude Code, gained a minimum git version in release 2.1.285. To upload a local repository on macOS or Linux, it requires git 2.31 or newer. That release also changed the handling of checkouts made with git's `--separate-git-dir` option: they used to be uploaded with an older method, and they are now refused.